**Q: My C# code branches on why a response stopped, and I've come across a value about the context window that my handling doesn't cover. What's it called, and when was it added?**

The stop reason is `model_context_window_exceeded`. The Anthropic C# SDK added it in version 12.38.0, released 2026-07-23, and it was the one feature in that release. A stop reason is the value that says why a response ended, so code that branches on stop reasons and was written before 12.38.0 may have no case for this one. Upgrade to 12.38.0 or later and add a branch for `model_context_window_exceeded`.